**Q: Halfway through a session, our app unlocks extra tools and switches thinking on. Does a Claude API message thread care?**

Yes, both changes conflict with it. A message thread lets calls after a conversation's first send only their new messages, and it holds part of the request fixed. Anything that alters a setting partway through the conversation works against that:

- a model router that picks a different model mid-conversation
- a top-level change of effort
- a top-level change of thinking
- an edit to `system`
- an edit to `tools`

Your tool unlock is an edit to `tools`, and a top-level switch to turn thinking on is on the list too. Compare each mid-session change with the field rules for message threads before adopting one.